**Worked Example: Researching an Acquisition Target with Claude for Financial Services**

A deal team is studying a company that its firm may acquire. The firm has Claude for Financial Services, which includes Claude Enterprise with specialized financial analysis capabilities, and it holds valid licenses for its data providers, S&P Global among them.

**Stage 1: Pull the company's record.** The S&P Global connector gives access to Capital IQ Financials, earnings call transcripts and more. An analyst asks, "Summarize this company's financials and what management said about margins on its earnings calls."

**Stage 2: Due diligence.** The analyst asks Claude to bring that material together with data from the firm's other connected sources. Synthesizing multiple sources in this way is the due diligence and research use case, which shortens deal analysis from weeks to days.

**Stage 3: Benchmarking.** Next comes the request, "Compare the target's performance and valuation metrics with those of its main competitors." Claude for Financial Services makes this kind of comparison across competitors using data from more than one provider.

**Stage 4: The memo.** With research and comparison finished, the analyst asks for an investment memo. The product creates comprehensive investment materials that carry data-driven insights and are professionally formatted.

**Where the product's role ends.** A team member proposes closing with, "Tell us whether we should buy." That request asks for investment advice, and Claude for Financial Services is built for research and analysis instead. The team treats the memo as research material and makes the investment decision itself.